**Q: Teleported a session in VS Code and now it's missing from Claude Code's Cloud list. Lost?**

Its absence from that list is intended. Claude Code 2.1.333 changed the Cloud session list in VS Code to keep hiding a newly teleported session for as long as its local copy exists. While you still have the local copy, the session stays out of the list.

That release also improved opening sessions from the Cloud tab in three ways. Remote Control sessions are labelled. When an open is refused, VS Code says why. When an open fails, it links to claude.ai.